The `file://` scheme is defined in the Model Context Protocol (MCP) specification as identifying "resources that behave like a filesystem". It is used by MCP Resources, which already address content by URI. The charter of the MCP Filesystems Working Group points to this existing scheme as one motivation for aligning Resources with filesystem semantics. Its other stated motivation is that agent platforms are converging on presenting services to models as filesystems.